The warehouse assistant that Tomás wrote assumes Claude asks for one lookup, gets the answer, and then asks for the next. He never switched on anything else, yet a question about stock, shipping, and supplier delays comes back with three requests together.

Tomás is seeing parallel tool use in the Messages API. When the tools that Claude wants don't depend on each other, it can ask for them all in one response, and it does so by default. A Claude Academy demo recorded in September 2026 on Claude Sonnet 5 (`claude-sonnet-5`) showed three independent lookups requested together; results may differ on newer models.

Each request arrives as a `tool_use` block with its own `id`. Tomás's loop has to handle every one of those blocks and send back one `tool_result` block for each, all in the next user message.